A 400 error ending in ``but no `web_fetch` tool was provided`` keeps hitting a customs-paperwork helper. Its code trims the tool list on follow-up requests, keeping only the in-house tariff lookup that it just answered.

On the Claude API, a server tool is one that Anthropic runs, and a turn can stop with such a call still unrun. The API needs that tool's definition in the resuming request. Two cases apply:

- After a mixed turn, where Claude called `web_fetch` together with a client tool that the helper's code runs, a request that drops the waiting server tool fails with the 400 above.
- After `stop_reason: "pause_turn"`, the paused content can end with a `server_tool_use` block that has not run, and omitting that tool produces a validation error.

Sending the same `tools` array as the earlier request avoids both failures.